To let a person's mods in Claude Code edit that person's own settings and key bindings, an administrator can relax the `sec-default` plugin. The files opened are `settings.json` or `cowork_settings.json` in the config folder as it was first read (or a file it links to) and `keybindings.json` there, written through `$.fs.write` or the mod's own Write or Edit. Mods the model wrote into dev-mods are included. Treatment is unchanged for project and local files, for a process, command or script naming a settings file, and for writes while the model's call on one is not allowed. The option is `allowModsToWriteUserSettings`.